**Glossary: terms behind Claude's preserved-thinking check**

These entries apply to Claude Fable 5.2, Claude Mythos 5.2, Claude Fable 5.1, Claude Mythos 5.1, Claude Opus 5.6, Claude Sonnet 5.6 and Claude Opus 5.5.

**Binding.** The tie between a thinking block and the conversation in which the model produced it. The system prompt, the tool list and the earlier messages all count as part of that conversation.

**History edit.** A change to any of those three things after the block was produced. Rewording the system prompt, adding a tool or shortening an old message can each make the request that sends the block back fail with a 400.

**Prefix mismatch.** The failure that a history edit causes. The error begins ``Invalid `signature` in `thinking` block`` and continues with "The block is bound to a different conversation."

**Tampered signature.** A separate failure that shares the same opening clause but lacks the "bound to a different conversation" sentence. It always returns a 400, and no value of `prefix_mismatch_behavior` changes that.

**`thinking.block_binding.prefix_mismatch_behavior`.** The request field that decides how a mismatched block is treated. With `"error"` the request fails; resending with `"drop_block"` gets past the 400. The field is in beta and requires the header value `thinking-binding-controls-2026-08-01`. Sent without that header, it produces a different 400, one that ends `block_binding: Extra inputs are not permitted`.

**Unset default in batches.** What the Message Batches API does when the field is omitted. The item is not failed: the mismatched blocks are dropped or, on some models, can be let through. A batch item returns as `errored` for a mismatch only if the request set `prefix_mismatch_behavior: "error"` explicitly.